A data engineer at a bank keeps hearing the same complaint from analysts: the AI assistant is helpful in general, but it cannot see the firm's own numbers, which sit in a data warehouse. She wants to know how another investment organization linked an assistant to its in-house data.

Norwegian Bank Investment Management (NBIM), manager of Norway's sovereign wealth fund, built custom MCP integrations for this. MCP stands for Model Context Protocol. According to Anthropic's financial services guide to building autonomous AI agents, these integrations connected Claude to NBIM's internal data sources, and one of those sources was its Snowflake data warehouse. The integrations were NBIM's own custom work, part of its organization-wide Claude implementation. For the engineer, the example names both the mechanism, MCP, and a concrete kind of system it reached, a Snowflake warehouse.